"Not operated, supervised, endorsed, or recommended by Schwab" is how third-party providers and AI tools are described to advisors who connect Schwab Advisor Center® information to Claude; the same statement calls them independent from Schwab. That wording belongs to the Claude marketplace listing for the Schwab Advisor Services connector, which names SchwabAdvisorCenter.com as the place to find further disclosures, terms and information.